**Sending documents to Claude without stored uploads**

To keep a PDF within HIPAA eligibility on the Claude API, include it inline in the `/v1/messages` request. PDF support in the Messages API is eligible for HIPAA readiness on that path only, and it is also eligible for zero data retention (ZDR), both Legacy and the beta EFS ZDR (Enterprise Frontier Safeguards). Uploading a file first means it stays stored until you delete it explicitly or its configured expiration arrives. That upload route is the Files API (`/v1/files`), which is marked "No" for ZDR and for HIPAA.